**I'm embedding two kinds of text for my RAG app, the stuff users type and the articles I search over. Is there some way to tell the embedding call which is which?**

Yes, the argument is `input_type`. It specifies the type of input text being embedded and takes one of two values: `"query"` or `"document"`. The questions your users type match `"query"`, and the articles you search over match `"document"`.

This comes from the recorded evaluation in the Claude Cookbook guide on retrieval augmented generation (RAG), published July 2, 2024. That guide builds its RAG system with Claude, an in-memory vector database and embeddings from Voyage AI.